**Does `model_binding_mismatch` belong with my prefix bugs?** *I assumed it was one more kind of history edit and added it to the causes table.*

Move it out. Preserved thinking on the Claude API involves two separate checks. One requires that the `system` prompt, `tools` and earlier messages match what each `thinking` block's `signature` recorded. The other decides whether the current model can read the block at all. `model_binding_mismatch` comes from the second: the conversation was routed to a model that cannot read its earlier thinking blocks.

A preserved-thinking migration report gives this its own section, "Reasoning lost by routing". List the conversations routed that way, the turns affected, and the routing decision that you recommend. This applies on models with preserved thinking, such as Claude Mythos 5.2 or Claude Opus 5.5.